Tablets on a ceramics factory floor call a shift-handover agent on port 8400 of a Docker host in the back office. The plant's developer is planning the move from release 0.14.0 and asks whether the tablets can keep the same address.

They can't connect directly anymore. On Docker Compose, self-hosted Claude Managed Agents releases after 0.14.0 listen on port 8400 only at `127.0.0.1`, the host's loopback address. Programs on the Docker host can reach the port, and other machines can't.

The way to serve remote clients is a TLS proxy on the Docker host. The developer puts one there and points the tablets to the proxy instead of to port 8400. The change applies to any Compose deployment coming from 0.14.0 or earlier.